# Test Plan: Verifying a Claude Tag Bundle Attach Helper

The helper under test attaches a Bundle, a named set of access for Claude, to a Slack channel using the Python SDK. It calls the Claude Tag API, which is in beta and limited to Claude Enterprise organizations.

```python
client = anthropic.Anthropic()

def attach(bundle_id, channel_id):
    return client.beta.organization.claude_tag.bundles.targets.create(
        bundle_id,
        target={"type": "slack_channel", "slack_channel_id": channel_id},
    )
```

**Fixture.** Pick a Bundle with `client.beta.organization.claude_tag.bundles.list()`, which returns the organization's Bundles. Every entry has `type` `"bundle"`, `id`, `display_name`, `description`, `instructions`, `created_at`, and `updated_at`. To confirm you have the intended one, pass its `capp_` ID to `client.beta.organization.claude_tag.bundles.retrieve()`, which reads a single Bundle. Use a private channel if the Bundle is sensitive, because channel members can use it through Claude.

**Test 1: the call returns a Bundle target.** A Bundle target stands for one attachment of a Bundle to a channel or workspace. Check that the returned object has an `id` such as `btgt_...`.

**Test 2: repeating the call returns the same target.** Attaching a Bundle again in the same place yields the existing target.

```python
bundle_id = "capp_011CZkZjLP1cWxj5EtMmdgbq"
channel_id = "slch_011CZkZmRt4vNq8sHbYw2KdX"

first = attach(bundle_id, channel_id)
second = attach(bundle_id, channel_id)
assert first.id == second.id
```

**Test 3: the caller stores both IDs.** Detaching takes the target's ID and the Bundle's ID, so verify that the calling code records the pair.

**Side effect to expect.** After an attach request, Claude Tag lets running sessions in the channel or workspace know that their access changed. Choose a test channel with that in mind.